`read_network` is a tool in the browser toolset of Anthropic's beta Messages API, represented by `BetaBrowserReadNetworkToolUseBlock`. It returns recorded network requests, one line per entry, covering method, URL, status, MIME type and timing. The record includes requests made since the driver attached to the tab and since the last read. Its only input is an optional `tab_id`. For a tab that predates attach, an empty result does not mean that there was no traffic.

```json
{
  "type": "tool_use",
  "id": "example_id_1",
  "name": "read_network",
  "toolset_name": "browser",
  "input": {}
}
```